**Keeping a mod tool's description visible to Claude on every turn**

Claude decides when to call a Claude Code mod's tool from its description, yet MCP tool search can defer a registered tool, leaving only the name visible until Claude searches for it. A mod whose tool should be weighed on each turn can have the complete tool loaded from the start. The setting is `isDeferred: false` in the `$.tool.register` call. It takes effect on Claude Code v2.1.293 and later, while older versions disregard it. In JavaScript:

```javascript
on('session.start', async ($, e, next) => {
  await $.tool.register({
    name: 'ticket',
    description: 'Look up a ticket by its id and return its title and status',
    inputSchema: { type: 'object', properties: { id: { type: 'string' } }, required: ['id'] },
    isDeferred: false,
  })
  return next(e)
})
```